**Can a service on an older Python interpreter take the 1.0 SDK?**

An environment running anything earlier than Python 3.10 did not meet the requirement of the Anthropic Python SDK release dated August 20, 2026. That release was v1.0, and 3.10 was its lowest supported version. A team checking dependencies for the upgrade would also have found a new HTTP library underneath: `httpx2` took the place of `httpx`. The replacement is a fork that is maintained and keeps API compatibility with the original.